`references/audit.md` is the Phase 1 reference file of Anthropic's eval-audit-and-sweep skill, and Claude is told to read it before acting on an audit. The file is a health-check checklist for an LLM eval covering task design, harness design, metrics hygiene and grader design, with LLM-judge biases included under grader design. It also explains how to report findings in measured, non-dogmatic language.